A restaurant group's agent prepares documents for a dozen brands. Every job needs PDF handling, while the menu-writing rules differ by brand and live in each brand's GitHub repository. The developer is unsure where each kind of know-how gets configured.

Claude Managed Agents delivers skills (reusable, file-based expertise loaded on demand) by two routes, and they work together. Attached skills belong to the agent definition and go in the `skills` array at creation, which uses the `managed-agents-2026-04-01` beta. In Python:

```python
agent = client.beta.agents.create(
    name="Menu Agent",
    model="claude-opus-5-6",
    system="You prepare restaurant menus.",
    skills=[{"type": "anthropic", "skill_id": "pdf"}],
)
```

Repository skills arrive through the session. Mounting a brand's repository as a `github_repository` resource causes its root `.claude/skills` directory to be scanned at session start. That route needs a cloud sandbox and a trusted repository, because the files load as instructions without review.